The volume graph in the claude-tag-oncall charts reference (`references/charts.md`) plots one incident metric over time and carries two kinds of labelled line. Vertical lines mark the incident window, one at onset and one at each mitigation or deploy. A further line shows the threshold in the metric's own unit. That threshold is either the monitor's threshold or the target the team holds the signal to.